**Is Claude Mythos 5.2 a more powerful Fable?**

*I assumed Claude Mythos 5.2 was the stronger tier above Claude Fable 5.2 and that anyone could switch to it by changing the model string. Is that right?*

Both assumptions are off. Claude Mythos 5.2 (`claude-mythos-5-2`) matches Claude Fable 5.2 in capabilities. Its access is restricted, though: only organizations that Anthropic has verified through one of its verification programs, the Cyber Verification Program being one example, can use it. Changing the model ID won't work unless your organization is verified.

There are two ways to ask for access. You can apply to whichever verification program covers your use case, or you can get in touch with your Anthropic account team.